**Mid-session policy updates and MCP servers in older Claude Code versions**

A policy change that blocked an MCP server while a Claude Code session was already running did not always keep that server disconnected. A user could open `/mcp`, pick **Reconnect** or switch the disabled server back on, and the blocked server could connect anyway. That gap existed in Claude Code releases earlier than v2.1.257.